AfterShip Post-Purchase, a plugin for Claude in the Claude marketplace, lets users look into their shipments through chat after connecting their AfterShip data. According to its listing, a user can search shipments, review delivery status and tracking timelines, spot exceptions, and look up specific orders. Each of these is done by talking with Claude in conversation.